A logged entry on one model, a rejected call on another: that was the contrast for histories edited ahead of a replayed `thinking` block when no mismatch mode was chosen. Claude Fable 5.2 returned a 400 on the Claude API (observed 2026-11-25), and adding or omitting the beta header made no difference. Claude Haiku 5.5 listed the block as `thinking_mismatch_allowed` (observed 2026-10-14). A harness that serves both models therefore cannot assume one default for the field it left out, `prefix_mismatch_behavior`.